**Keeping vulnerability findings private for a public repository**

If a repository is public and its security findings should stay private, scan it inside a Claude Code session with the Claude Security plugin. The alternative to avoid is scanning pull requests in GitHub Actions, where a live vulnerability can be disclosed through the report artifact, the job summary, or the review on the pull request. Those outputs come from the plugin's GitHub Actions job.